# Timeline of INC-2025, a Fictional Incident in the On-Call Kit

The GitHub repository anthropics/oncall-kit, a reference implementation for putting Claude in a team's incident channel, includes invented incident threads as test fixtures. One of them is `test-fixtures/corpus/threads/INC-2025.md`. Its heading dates it 2026-06-05 and marks it "FICTIONAL — test fixture", so none of the events below happened. The file is written as a chat thread between an alerting bot and one fictional responder, Mel Ortiz.

1. **Alert, 2026-06-05 14:38.** The account alerts-bot reports that `runner-capacity` is firing and points readers to the #ci-alerts channel.
2. **Acknowledgment.** Mel Ortiz takes the incident with a short "on it."
3. **First hypothesis.** Ortiz guesses that a cloud quota is responsible, drops the idea because the quota dashboard is green, and turns to the autoscaler itself.
4. **Investigation.** The thread lists `runner.available` by pool, the autoscaler logs and a command marked as read-only:

   ```
   kubectl get nodes | grep NotReady
   ```

5. **Version check.** Ortiz compares node image and driver versions against the last known good ones.
6. **Root cause.** A kernel update broke cgroup limits on one pool.
7. **Fix.** Ortiz rolls back the node image.
8. **Resolution, +55m.** Metrics are back to baseline and the incident is resolved.

Only the opening alert carries a clock time, and the closing message uses the relative marker +55m. The simulated thread covers a whole incident, from the alert through investigation, root cause and fix to resolution, and it keeps the wrong first guess in the record.